**Q: One of my variants failed to rebuild halfway through a run. I assume that means something's broken and the whole batch gets cancelled?**

No on both counts. The design-space-explore skill in Anthropic's Claude for Manufacturing plugin treats regeneration failures, where the CAD model can't rebuild cleanly with a given set of parameters, as normal rather than as bugs. Self-intersecting geometry and features that fail to rebuild turn up routinely at the extremes of a parameter range. Two typical cases are a wall thin enough to intersect a rib and a fillet radius too large for the available edge length. Such a failure does not abort the batch. The skill has Claude record the variant as `status: regeneration_failed` and carry on with the remaining ones.